A working folder in Claude Cowork is a folder on the user's machine that Claude reads from and writes to. For account research, the user drags the relevant files into one folder, for example last call notes, a saved 10-K (the company's annual filing) and internal account docs, then points Claude at it. Claude reads the files in place and saves the finished brief back to the same folder.